**I looked through the environment's `networking` fields for a switch that disables web search in Claude Managed Agents and found none. Where is it hiding?**

On the agent rather than the environment. Each web tool, `web_search` and `web_fetch`, is configured through its `configs` entry in the agent toolset, and setting `enabled: false` there switches it off. The two domain lists, `allowed_domains` and `blocked_domains`, go on that same entry. The `networking` block holds the policy `type` and, for `limited`, the fields `allowed_hosts`, `allow_package_managers` and `allow_mcp_servers`.

The recommended practice is to turn both tools off unless the job needs the web. Keep in mind that `unrestricted` networking and self-hosted environments do not limit these tools, so the environment will not restrict them for you in those setups.